**How do I pick a winner from a latency sweep without cherry-picking?**

Fix the criteria before you look at results. The Claude latency optimization cookbook (November 2, 2026) does this in Python with a frozen dataclass:

```python
@dataclass(frozen=True)
class Bounds:
    """What a product fixes before it looks at any result"""
    bar: float  # the share of tasks it needs right
    metric: str  # the wait its users feel: "p50", "p90", "first token p50", or "first token p90"
```

Each product gets `bar=0.95` and its own metric. Selection then drops settings under the bar, sorts the remainder and takes the first:

```python
inside = [cfg for cfg in SETTINGS if not bounds.outside(cfg)]
inside.sort(key=lambda cfg: RACE.value(cfg, bounds.metric))
pick = inside[0]
```

Here `RACE` is the cookbook's own results object, `SETTINGS` lists the tested configurations, and `bounds.outside` flags those under the bar. Another setting is marked as tied with the fastest when its comparison with `pick` returns the verdict "not significant".